A request URL can be written to logs that an organization's own encryption key doesn't protect, which matters when the URL holds search terms. For Claude Enterprise organizations with customer-managed encryption keys (CMEK), two documented examples exist, and they aren't a complete list. One is chat search on an outdated mobile app: a Claude for Android release before 1.261123 or a Claude for iOS release before 1.260916. The other covers both web and apps, and consists of the name-lookup search boxes for things like members, artifacts, and projects.